**Support thread: "Our platform isn't covered by server-side fallback. What can C# do?"**

*Question.* We call Claude from the Anthropic C# SDK on a platform that is neither the Claude API nor Claude Models on Google Cloud (Anthropic managed). Some conversations end with `StopReason` equal to `"refusal"`. Can another model pick those up?

*Answer.* What you see is the behavior without any fallback: the response carries a `StopDetails` object with the refusal's `Category` and an `Explanation`, and the request goes no further. Fallbacks have to be switched on. Server-side fallbacks, a beta feature, are documented only for the two platforms you named, so yours uses `BetaRefusalFallbackHandler` from the `Anthropic.Helpers` namespace. Add it to `Handlers` on your platform's client. Here `AnthropicClient` stands in for that client:

```csharp
var client = new AnthropicClient {
    Handlers = [new BetaRefusalFallbackHandler { Fallbacks = [new("claude-opus-4-8")] }]
};
```

*Follow-up.* We serve many chats at once. Is there anything to set up per chat?

*Answer.* Yes. The handler's state is per conversation. Obtain it from `BetaFallbackState.Create()` and scope it with a `using` block:

```csharp
var fallbackState = BetaFallbackState.Create();
using (fallbackState.Use())
{
    // requests for this conversation
}
```

*Follow-up.* One of our features runs on `claude-sonnet-5-5`. Does the same setup apply?

*Answer.* That depends on whether the request sends `between_tools`. A `claude-sonnet-5-5` request that sends it can't use the handler. Keep a second restriction in mind if that feature ever runs where server-side fallbacks are documented: there, the array form of the request's `Fallbacks` parameter may list `claude-sonnet-5` and no other model for `claude-sonnet-5-5`.